**Q: Is there a way for Claude to remember things from one conversation to the next when I use the Messages API? How much would I have to build?**

Use the memory tool. This Messages API tool lets Claude store information in a directory of memory files and read it back, so the information carries across conversations.

The SDKs reduce the work through memory tool helpers. These helpers handle the memory tool's interface and also the tool-use loop, meaning the cycle of running Claude's tool calls and returning results. With them in place, the only piece your code supplies is the storage.